**Q: First contribution to the Anthropic C# SDK here. I see a `next` branch, so that's where upcoming work goes and where my PR should point, right?**

No. Pull requests to anthropics/anthropic-sdk-csharp target the default branch, which is `main` on the public repo. The `next` branch belongs to release automation, so contributors shouldn't open PRs against it or push to it. A commit that lands on `next` outside the release flow breaks the sync. Before asking for review, rebase onto the current default branch as well, because a stale base shows up in the PR as dozens of unrelated "changed" files.